Nadia maintains a Claude Code plugin for her accounting software team. Her tests had passed for weeks, and after an update two of them turned red although she had not touched the plugin's code.

The cause may be stricter checking in `claude plugin test`, the command that runs a plugin's tests. Claude Code 2.1.292 (October 6, 2026) changed two cases that used to pass silently. A failed `expect` inside a hook that the test registered began failing the test. So did a stub answer, a stand-in reply supplied by the test, that the engine refuses. Her earlier green results could have hidden either problem. Nadia reruns the command and inspects the `expect` calls in her test hooks and her stub answers:

```bash
claude plugin test
```